A developer's nightly script runs `claude -p` and checks at startup that Claude can read web pages by searching the tool list for `WebFetch`. After an update the check fails, although page lookups still succeed.

The cause is Claude Code's built-in `web-fetch` subagent, which reads pages on Claude's behalf and is available with a claude.ai sign-in on v2.1.287 or later. In `claude -p` or the Agent SDK, the `system/init` event shows whether it is in use:

| State | `agents` | `tools` |
| :- | :- | :- |
| Subagent in use | lists `web-fetch` | doesn't list `WebFetch` |
| Subagent turned off | still lists `web-fetch` | lists `WebFetch` again |

Because `agents` lists `web-fetch` in both states, that field alone can't tell them apart. His script should read both fields: `web-fetch` in `agents` with no `WebFetch` in `tools` is the sign that the subagent handles fetches.